Teams that pick a language for a tool-using Claude application should check who will run the agentic loop, the cycle of executing the tools Claude requests and sending results back. Seven Claude API SDKs (Python, TypeScript, C#, Go, Java, PHP and Ruby) can automate that cycle with their beta tool runner. Other developers write the cycle by hand, as the manual loop, when they want human-in-the-loop approval, custom logging or conditional execution. For one SDK the manual loop is the required route because no tool runner exists there, and that SDK is Rust.